On his second week at a new job, Kwame inherits a subscription billing service with no handover notes. Some customers see the wrong renewal date, and he has been searching for the word "renewal" and opening files one after another, sketching the path on paper.

Claude Code can do that reading for him, because it reads and understands a codebase. Two kinds of request suit his situation. He can ask Claude Code to explain a feature, for example "Explain how renewal dates are calculated." He can also ask it to trace a bug throughout the code, for example "Trace why some customers get the wrong renewal date." Claude Code has direct access to the whole codebase, so Kwame doesn't paste files in. It can make mistakes, so he checks its findings against the code.